**My whole team writes Node, and we'd planned to put an Express server in front of Zoom Scribe as a proxy. Is that a reasonable shape, or are we fighting the intended design?**

It is a reasonable shape. The Samples Validation reference in the Scribe skill of the Zoom plugin for Claude reports that Zoom's official quickstart, the `zoom/scribe-quickstart` repository on GitHub, confirms a Node/Express proxy architecture as a valid implementation model. The wording is "a valid implementation model", so it supports your plan without ruling out other designs. The same reference cautions that the quickstart is an app demo and not a complete production reference.